Priya trains models on a shared Linux server with no graphical desktop. On her laptop she signs in to AWS inside Claude Desktop, and she would like Claude to work on code on the server over SSH. She assumes that any AWS login on the server would need a browser, which it lacks.

Her company deploys Claude Desktop on 3P with in-app AWS sign-in. In that setup, Code sessions over SSH to a Linux or macOS host sign in with an AWS profile that belongs to the host. That profile has to use the account and role the administrator configured in `inferenceBedrockSsoAccountId` and `inferenceBedrockSsoRoleName`. Each user creates one on the host, so Priya runs this on the server:

```bash
aws configure sso --use-device-code
```

The command needs no browser on the host. A colleague who shares the server sets up a profile separately.